Grace, a lab technician, exports results from a Python script and then spends twenty minutes drawing cell outlines and shading unusual values by hand. She wants to see code that produces a finished-looking sheet and to know which library to learn.

The Python examples in the `agent/` folder of Anthropic's Claude Agent SDK Excel Demo are a useful place to look. In addition to the Workout Tracker and Budget Tracker, they cover custom spreadsheet generation with styling, borders and conditional formatting, meaning formatting that depends on a cell's value. The Python library the demo uses is openpyxl, documented at openpyxl.readthedocs.io.

To explore them, Grace needs Python 3.9+, a virtual environment in `agent/`, and `pip install -r requirements.txt`. The Excel Demo is intended for local development only, so it serves her as study material and should not be deployed to production or used at scale.